The developer of a podcast-ad placement tool plans a careful three-day upgrade of her agent's older delegation setup: change the type on Monday, restore the helpers on Tuesday, reconnect the consulting model on Wednesday.

Claude Managed Agents (beta) expects the move from `coordinator` to `multiagent_20261001` as one agent update carrying a complete `multiagent` block. Build it this way:

1. Set `type` to `"multiagent_20261001"`.
2. Put the agents it can call in `subagents.predefined_agents`. The entries keep the form they already have.
3. If there is an advisor (a model the primary thread consults), set `advisor` to `{"type": "enabled", "model": "..."}` with that model.
4. Send everything in a single update.

Her staged plan would leave Monday's agent with an empty subagent list and a disabled advisor, because this update replaces the block and omitted settings take defaults. The new type is not available on Amazon Bedrock.